Identifying and tracking teammate agents in Claude Code changed over two consecutive releases. Version 2.1.289 gave plugin hook events one agent id, brought `agent.spawn` to teammates, and added idle and waiting states to `$.agent.list()`. Version 2.1.290 followed by excluding a teammate's subagents and forks from firing TeammateIdle hooks. It also changed Agent results: code that wants an in-process teammate's `name@team` address reads `teammate_id`, and code that wants its agent ID reads `agent_id`.